**Finding which specific error a marketplace archive check returned**

A client that needs to tell `sandbox_egress_restricted` apart from `unsupported_charset` after uploading a plugin marketplace `.zip` to the Claude API reads the response body. The code sits under `error`, then `details`, then `error_code`, giving the full path `error.details.error_code`. That location applies to both specific errors of Validate Plugin Marketplace Archive (`POST /v1/organizations/plugin_marketplaces/validate_archive`). This Plugins API call is open to Claude Enterprise organizations, except those with HIPAA readiness enabled, and it is unavailable to Claude Platform (Claude Console) organizations.